Two questions came out of a demo at a screenwriting-feedback startup. The product manager asked what content the traces of Claude calls would include and where the limits are, and the finance analyst asked how tokens are counted in them. The developer had no firm answer to either.

Claude Platform's OpenTelemetry tracing has content modes, which come with limits, and it has token counting rules. Both are covered in the overview at `https://platform.claude.com/docs/en/manage-claude/opentelemetry.md`. The content modes and limits address the first question, and the token counting rules address the second.

The overview also includes example traces, which the developer can bring to the next meeting, and it sets out the coverage of SDK tracing versus API tracing, so the team can see what each kind captures.